**Q: I'm new to administering Claude Desktop. Can I offer a remote MCP connector to staff without it being active in everyone's sessions?**

You can in a third-party (3P) deployment. Claude Desktop v4.29.0 (2026-10-27) added `defaultState` to remote entries in `managedMcpServers`, the setting that lists the MCP servers your organization provides. With `defaultState` set to `off`, the connector is provided but stays out of each person's sessions until that person turns it on under Connectors in the + menu.

Take care with a connector that people already use. Adding `off` to it turns it off for everyone who has not switched it on, and those people then have to enable it from the + menu.